When two modifications go into the same eval run, no one can tell which of them caused the score to move. Keeping a result traceable to its cause therefore means scoring a single change at a time, for example merging one pair of subagents or folding one subagent into the main agent. This limit of one change per eval run applies throughout the `single-agent-loop` skill, which Anthropic publishes in the single-agent-loop-kit repository on GitHub.